**Where do the migration settings go on each operating system?**

*We run a mixed fleet: Windows, Macs, a few Linux boxes. Where do I change the configuration to migrate Claude Desktop to Claude Enterprise? Can I use the per-user registry hive on Windows?*

No, `HKEY_CURRENT_USER` isn't the place for it. Edit the policy or profile that carries your Claude settings:

* **Windows:** an `HKEY_LOCAL_MACHINE` policy.
* **macOS:** a configuration profile.
* **Linux** (Claude Desktop is in beta there): the root-owned file `/etc/claude-desktop/managed-settings.json`, with the keys written as JSON. Claude ignores every key in that file if it fails the ownership and permission rules.

Try the change on a few computers before the whole fleet.